Which machines remain on the old certificate authority (CA) after a replacement install with a new certificate option joins an MCP tunnel in Claude Enterprise? Any Docker Compose hosts that you added do, because they continue with the first install's CA. Wait for the replacement to pass the tool call test. Then, under each host's own name and directory, remove it and add it again from the replacement. This remove-and-add cycle is how added hosts are moved.